**Q: I'm a subscriber, and Claude Code now shows a message about usage credits at startup. I thought fast mode was just part of my plan?**

For subscribers, fast mode draws from usage credits, and the message is there to tell you so. Claude Code 2.1.345 (December 10, 2026) added this notice. It appears in two places: at startup when fast mode is on, and in the `/fast` command. Seeing it when Claude Code starts means that you have fast mode turned on. What that release added was the notice itself, so that subscribers know where their fast mode use is drawn from.